Rerunning the effort sweep, meaning testing your evals again at different effort levels, is part of moving to Claude Fable 5.2. Effort sets how much the model thinks and how many tokens it uses. The levels keep the same order across Claude models, yet the amount of thinking that a given level produces can differ from one model to another. For that reason, a value tuned on Claude Fable 5.1 or Claude Opus 5.5 should not simply be copied over.